When a lab on a Claude Team or Enterprise plan wants its members to run single cell genomics analysis through Claude, the work is split. Availability across the organization is handled by an Organization Owner, and installation is left to each person, who does it within the Claude Desktop App. This division applies to the 10x Genomics integration, which is distributed as a desktop extension.